`autoAllowBashIfSandboxed` is a `bool` key in the Python Agent SDK's `SandboxSettings` that auto-approves Bash commands when the sandbox is enabled. Its default is `False`, and that `False` default requires Python SDK v0.2.182 or later. Set it to `True` alongside `enabled` in the dict passed to the `sandbox` option to get the auto-approval.

```python
from claude_agent_sdk import ClaudeAgentOptions

options = ClaudeAgentOptions(
    sandbox={"enabled": True, "autoAllowBashIfSandboxed": True}
)
```